**`evaluated_permission` on custom tools: what `ask` requires**

`evaluated_permission` reports the permission outcome for a custom tool call in Claude Managed Agents (beta). Java and PHP spell it `evaluatedPermission`, and C# and Go spell it `EvaluatedPermission`. A value of `ask` means the call needs your decision, which you give through the standard `user.tool_confirmation` event; custom tools have no separate approval event. An allowed call is still unfinished, because a custom tool executes in your system. Your client runs it next and sends the output back in a `user.custom_tool_result` event.